**Q: How does data get from the poller into my `--on-work` script? I'd like the complete picture of inputs.**

It arrives through two channels. In self-hosted Claude Managed Agents (beta), `ant beta:worker poll --on-work` calls your script for each claimed work item and writes that work item as JSON to the script's standard input. It also provides four environment variables:

- `ANTHROPIC_SESSION_ID`: the session that the work item represents
- `ANTHROPIC_WORK_ID`: the claimed work item
- `ANTHROPIC_ENVIRONMENT_ID`: the environment whose queue is served
- `ANTHROPIC_ENVIRONMENT_KEY`: the credential for that queue

```bash
#!/bin/bash
work_json="$(cat)"
echo "Claimed $ANTHROPIC_WORK_ID for session $ANTHROPIC_SESSION_ID"
```

`ANTHROPIC_WORK_SECRET`, the work item's secret for its session, is not among the variables that the poller sets.